The Zoho Billing MCP connector, which gives AI assistants natural-language access to billing and subscription data, provides four tools. Its Claude marketplace listing names them as follows:

- `ZohoMCP_executeTool`
- `ZohoMCP_getFeatures`
- `ZohoMCP_getSchema`
- `ZohoMCP_listTools`

Each of the four names starts with the same prefix, `ZohoMCP_`, followed by the part that distinguishes that tool from the others.